Months ago, someone at a moving company switched off the installer step in the cluster config that connects Claude to the truck-dispatch tool. A developer about to wipe the old root certificate should find that first. Before deleting a certificate authority (CA) that setup created for a Claude Enterprise MCP tunnel, check the configuration and correct any value that differs, because the deletion can't be undone.

On Helm, look in `values.yaml`, or in the Application on Argo CD:

- `tunnel.domain` is set.
- `certificates` has only `setupTokenSecret`, which names the `tunnel-setup` Secret.
- `setup.skip` isn't `true`.

The moving company's file has `setup.skip` set to `true`, so it gets corrected. On Docker Compose, the `setup` service and `.env` must match the reference deployment, apart from your own values, any forward proxy lines and any `COMPOSE_PROJECT_NAME` line.